SDK-based context compaction, enabled with `compaction_control` in the Claude Agent Python SDK, replaces history with a summary whenever token usage exceeds a configurable threshold. It needs follow-up once it is running. The November 24, 2025 Claude Cookbook tutorial recommends monitoring when compaction triggers, verifying that quality is maintained, and adjusting the threshold to the workflow's specific needs. A task that requires extensive historical context, for example, warrants a higher threshold. For Opus 4.6, the tutorial's recommendation is server-side compaction.